**`429` and the `503` refusal, by request number**

`429` and a `503` refusal (status 503 with top-level `"type": "error"` and a `retry-after` header) revoke nothing. When the first request in Anthropic's Python refresh sample for Linked billing (Claude Platform OAuth, beta) receives either one, the original tokens are saved back and `httpx2.HTTPStatusError` is raised, so your code can wait and send again. The second request gets no such treatment: any status other than `200` keeps the connection on hold.

```python
if response.status_code != 200:  # second request
    raise hold_error(connection_id, "The second refresh failed.")
...
if response.status_code != 200:  # first request
    save_tokens(connection_id, tokens)
    response.raise_for_status()
```